**A reviewer flagged my judge rubric for our Claude docs assistant as too vague. It has scales for helpfulness and quality. What would satisfy them?**

Replace the scales with concrete claims that the judge can check against the response. A line like "rate helpfulness 1-5" is the kind of vague scale to avoid. For an assistant that answers from supplied context, criteria in the right form look like this:

```text
- The response cites at least one source from the context.
- The response does not fabricate API parameters.
```

Each line names something specific that either holds or does not. Write rubrics this way in both grading modes: when the Claude judge scores one output alone (pointwise) and when you give the rubric to a judge comparing two outputs (pairwise).